Direct application to Anthropic is an alternative onboarding path for Enterprise Frontier Safeguards (EFS) on Claude Platform. For customers who apply this way, a separate flow takes the place of three standard steps: checking eligibility, creating and marking the user profile, and waiting for Anthropic's approval. The platform accepts the EFS terms while setting up its organization, and earlier acceptance of the zero data retention (ZDR) terms doesn't remove that requirement.